The cwc-makers plugin for Claude Code, which onboards the Code-with-Claude Makers Cardputer kit, lists Python 3.10+ on the host machine as its prerequisite. Git is optional. The `/maker-setup` command clones the `moremas/build-with-claude` repository, and if git is missing from the host it falls back to a curl+tar download to fetch it.